The 3-statement-model skill in Anthropic's anthropics/financial-services repository lists the key drivers that Claude should sensitize, meaning vary, across the Base, Upside and Downside scenarios. They are revenue growth, gross margin, SG&A % (selling, general and administrative expense), DSO/DIO/DPO (days sales, inventory and payables outstanding), CapEx % (capital expenditure), interest rate and tax rate.